An associate covering software stocks keeps getting the same pushback in review: why these peers, and why judge the company on sales instead of earnings? Anthropic's initiating-coverage skill, in the equity-research plugin of the anthropics/financial-services repository, builds both answers into the report. In its Task 5 (Report Assembly) structure, the Comparable Companies section of 300-400 words gives the rationale for choosing the 5-10 peer companies. It presents a statistical summary of max, 75th percentile, median, 25th percentile and min. It explains the choice of multiple among EV/EBITDA, EV/Revenue and P/E, where EV is enterprise value and P/E is price to earnings. It justifies any premium or discount the target company deserves, and it states a comparable companies value per share.